A bookkeeper who handles accounts for a cleaning company has been asked why one cleaner's overtime looks high. A summary total cannot answer that. He needs to trace the figure back to the individual clock-ins and clock-outs behind it.

The payroll-prep skill in Anthropic's Small Business plugin provides an XLSX run sheet, a spreadsheet version of the payroll review, for this kind of check. It has one row per person per pay type, so the cleaner's regular pay and overtime pay sit on separate rows. It also has a detail tab with every punch. The skill's stated purpose for this layout is that the owner or their bookkeeper can audit any line. The bookkeeper finds the cleaner's overtime row, opens the detail tab, and compares that figure against the recorded punches.